**I have a service account ID. How do I see which workspaces it belongs to, and add or drop one, from Python?**

Use the beta resource `client.beta.organization.service_accounts.workspaces` in the Anthropic Python SDK. It has three methods. `list(service_account_id, **params)` sends GET /v1/organizations/service_accounts/{service_account_id}/workspaces and returns `SyncPageCursor[BetaServiceAccountWorkspaceMember]`. `add(service_account_id, **params)` sends POST to that same path and returns a `BetaServiceAccountWorkspaceMember`. `remove(workspace_id, *, service_account_id)` sends DELETE /v1/organizations/service_accounts/{service_account_id}/workspaces/{workspace_id} and returns `WorkspaceRemoveResponse`.

Watch the argument order on `remove`: the workspace ID comes first, and the service account ID must be passed by keyword.

```python
page = client.beta.organization.service_accounts.workspaces.list(service_account_id)

client.beta.organization.service_accounts.workspaces.remove(
    workspace_id,
    service_account_id=service_account_id,
)
```